**Q: When switching someone from one breakout room to another in the Zoom Web SDK, I believe there's a dedicated method and I pass it the room they're going to. Is that so?**

That's right. The method is `ZoomMtg.BreakoutRoom.moveUserToBreakoutRoom`, which moves a participant between breakout rooms. In the example from the Breakout Rooms reference of the Zoom plugin for Claude, `targetRoomId` holds the ID of the destination room and `userId` identifies the participant being moved. The call also takes `success` and `error` callbacks:

```javascript
ZoomMtg.BreakoutRoom.moveUserToBreakoutRoom({
  targetRoomId: 'destination-room-id',
  userId: 12345678,
  success: (response) => console.log('Moved:', response),
  error: (error) => console.error('Error:', error)
});
```